**Matching agent activity to a status value**

When a temporary error hits a Claude Managed Agents session and the retry happens on its own, the status reads `rescheduling`. An agent that is busy executing puts its session in `running`, while an agent that needs input before it can continue puts it in `idle`. A session that is over shows `terminated`. These four values make up the session statuses in the Managed Agents beta.